**Setting the console's base URL in managed settings too**

`ANTHROPIC_BEDROCK_BASE_URL`, set in a computer's managed settings to the same address as the Enterprise Admin Console's base URL, can resolve a conflict where a managed cloud credential stops Claude Code from using the console connection. On Microsoft Foundry, set `ANTHROPIC_FOUNDRY_BASE_URL` in place of `ANTHROPIC_FOUNDRY_RESOURCE`. Developers then start Claude Code again. The option has two limits: the connection's **Credential kind** can't be **Identity provider sign-in (OIDC)**, and neither the managed settings nor the **Connection** page may set custom request headers.